Every question sent to a museum's audio-guide assistant carries the same long block of exhibit notes. The developer, preparing a list of savings to try on the Claude API, files "reuse the repeated material" under temporary measures, to be switched on in peak season and removed afterward.

That item is prompt caching, and it belongs elsewhere on the list. Prompt caching is a free win, meaning a lever that lowers what the museum pays without lowering output quality. It is among the levers applied first, ahead of tradeoffs such as effort or model choice, and it stays on permanently rather than seasonally.

To estimate the saving, the developer should fetch Anthropic's current Pricing and Cost Optimization pages, since per-model figures change with each model release, and then confirm the number on the guide's own traffic.